Which agent, which version of it, and which environment? A new session in the Python example for migrating a Messages API loop to Claude Managed Agents (beta) answers all three questions at creation. The first two answers travel together in `agent={"type": "agent", "id": agent.id, "version": agent.version}`. The third is `environment_id=environment.id`. Both arguments go to `client.beta.sessions.create()`, after the agent and the environment have been created.

```python
session = client.beta.sessions.create(
    environment_id=environment.id,
    agent={"type": "agent", "id": agent.id, "version": agent.version},
)
```